Zingage CEO Victor Hunt said that operating Claude daily in production, at scale, has made his company's thinking about good agentic AI sharper. He described the effect as cumulative: "That compounds over time in ways that are hard to overstate." Zingage is an AI agent platform for home care agencies, and Claude powers its reasoning layer.